**Q: Beyond sorting transactions, can Claude tell me about money owed to me and how my business is doing?**

A: It can, through the QuickBooks in Claude plugin that Anthropic and Intuit built and Anthropic launched on December 8, 2026. For getting paid, you can ask who is late on an invoice, and Claude can draft a reminder email. For cash, you can check whether you have enough to cover payroll and bills, with a question like "Can I cover payroll this month?" For overall performance, request your profit and loss or cash flow and then dig into anything that looks off. Anthropic suggests "Why did my expenses go up this month?" as a good place to start.